At the bench, a lab technician purifies a newly expressed designed protein, puts it in the spectrophotometer to read its concentration, and gets nothing usable.

Anthropic's binder-gauntlet back-tests page (`backtests.md` in anthropics/life-sciences) describes this problem. Routine A280 measurement, absorbance at 280 nm, is computed there from tryptophan (Trp) and tyrosine (Tyr) content, and zero means not measurable. Every one of the 24 reference proteins has at least one Trp or Tyr; the weakest absorber, the anti-HER2 DARPin, absorbs 0.23 at 1 mg/ml. De novo helical designs often have neither residue, and then routine A280 concentration measurement does not work.

The page calls this "trivial to design out at round one and a nuisance to discover at expression." For the next batch, the technician can ask the design team to check each sequence for a Trp or Tyr in the first selection round.